**Q: I'd like to tweak how one of the actions behaves in the Claude browser demo, maybe add a small feature too. What's the workflow for that?**

There are two steps for modifying the browser-use-demo in Anthropic's claude-quickstarts repository. First, edit `browser_use_demo/tools/browser.py`, the main tool file that contains all of the browser actions, to add your feature or change existing behavior. Second, rebuild the Docker image. The README notes alongside that step that a volume mount allows live Python code updates. The demo runs through Docker Compose, and the README gives this command for development with file watching, which auto-syncs changes:

```bash
docker-compose up --build --watch
```